Why does the Claude Console present a required checkbox about protected health information whenever you enable the beta Enterprise Frontier Safeguards for a workspace? On Claude Models on Google Cloud (Anthropic managed), that extra step applies to an organization that already has access to the feature and has two arrangements at once: a Business Associate Agreement with Anthropic and Legacy Zero Data Retention. Expect it on every workspace where you turn the feature on.